The data retention exemption is one of two things that a company can get when Anthropic approves an application made from a software vendor's link. Under it, Covered Models, meaning the models that require data retention, run under the vendor's Legacy zero data retention (Legacy ZDR) for the Claude requests that the company sends through that vendor. The second is Enterprise Frontier Safeguards (EFS), a beta program, which those requests receive if the vendor supports it.